Teaching AI Fluency, the Claude Academy course that builds on the 4D AI Fluency Framework, shows educators how to teach two loops. One is the Delegation-Diligence loop and the other is the Description-Discernment loop. By the end of the course, participants should be able to teach these loops as connected strategic and tactical processes.